A tour guide picked English the first time she spoke a prompt into the Claude app. Now she spends her days working in Italian and wants to speak her prompts in that language instead. The language for dictation, the speech-to-text feature of Claude for iOS and Android, lives in Settings and can be switched at any point after the first choice. She opens the side menu and taps the gear to reach Settings; depending on her screen, that entry may show her initials or photo instead. From there she taps "Voice and dictation," then "Language" under Dictation, and chooses Italian. Italian is on the list of supported languages, with the caveat that dictation in languages other than English is in beta.